`agent.custom_tool_use` is the only tool event that the simple Python streaming loop for Claude Managed Agents matches. Apart from it, the loop watches `session.status_idle` to decide when to exit. Built-in tool calls and MCP tool calls have no case in it. To cover them, the developer adds an `ask` branch for those tools, so that a call paused for approval gets an answer.

```python
match event.type:
    case "agent.custom_tool_use":
        ...  # handled by evaluated_permission
    case "session.status_idle" if event.stop_reason.type != "requires_action":
        break
```